**What the MCP Security IG leaves out: hardening guides and business information**

The Model Context Protocol (MCP) Security Interest Group excludes product-specific hardening guides from its scope. Step-by-step configuration for an individual host application or cloud platform is documentation for that product rather than protocol work. The group also excludes competitively sensitive or non-public business information, as the MCP Antitrust Policy requires.